**DNS and cloud metadata on runners behind the Agent Proxy: handled, or my job?**

That work falls to you. The self-hosted Agent Proxy for Claude Code, in public beta, doesn't close DNS, the cloud metadata server, or the route from a Kubernetes pod to its own node. Block both DNS and the metadata server for whichever account or pod your Claude Code sessions run as. On Kubernetes there is an extra catch: certain network plugins still allow a pod to connect to the node it is running on. Test these paths rather than assuming that the blocks took effect.